An IT administrator has just inherited responsibility for a small insurance brokerage's faxing. Nobody left notes, so he needs to find out which people and which numbers are involved, and he wonders whether the plugin connected to Claude can look such things up.

Fax.Plus, a plugin for sending and receiving faxes from Claude, lists six tools about users, members, numbers and tokens in its Claude marketplace listing. For people, there are `get-user`, `list-members` and `get-member-details`. For numbers, there are `list-numbers` and `get-number`. For tokens, there is `get-token-info`.

Going by the names, `list-members` and `list-numbers` fit his first question, while `get-member-details` and `get-number` fit a closer look at one entry. All six names begin with "get" or "list". The Fax.Plus listing gives these names without descriptions, so it does not state what each tool returns.